Entering two hundred submissions into a film festival's programming database takes at least one screen capture each, and the developer's loop simply appends everything to the conversation.

With Claude's computer use tool, every screenshot adds roughly 1,000–1,800 input tokens, so two hundred of them come to about 200,000–360,000. Tokens aren't the only constraint: the Claude API also limits image count and request size, and the history has to be shortened before it reaches those limits. Tool result clearing covers only part of this. It saves tokens without invalidating thinking, but the screenshots it clears still count toward both limits. To actually shorten the history, use on-demand compaction (in beta) on models with preserved thinking, and prune, meaning remove, older screenshots on other models.